**I figured deleting Plugin installation settings in the Claude Plugins API has its own rate limit, separate from our other Plugin changes. How fast can I go?**

The limit is 60 requests per minute per organization, and it isn't separate. The Remove Plugin Installation Setting endpoint (`DELETE /v1/organizations/plugins/{plugin_id}/installation_settings/{target}`) shares that allowance with every Plugins API request that creates, changes, or deletes something. If another job in your Claude Enterprise organization is modifying Plugins during the same minute, its requests and your removals draw on the same 60.

A second constraint applies apart from the rate limit: installation-setting writes for the same Plugin, removals included, should be sent one at a time, since simultaneous ones can be answered with `503` and `x-should-retry: true`.